The operations director of a furniture wholesaler has no programmers on staff. She wonders whether AI tools that write software matter only to engineers, or whether her purchasing and support staff could use them too.

Anthropic addressed this question in "How Anthropic teams use Claude Code", published July 24, 2025 and based on interviews with employees across the company. Claude Code is an agentic coding tool, a kind of tool that Anthropic says helps developers accelerate workflows, automate repetitive tasks and tackle complex programming projects. Many uses were predictable, such as debugging and navigating codebases. Others surprised Anthropic: lawyers built phone tree systems, marketers generated hundreds of ad variations in seconds, and data scientists created complex visualizations without knowing JavaScript.

Anthropic concluded that agentic coding does more than accelerate traditional development. It dissolves the boundary between technical and non-technical work, "turning anyone who can describe a problem into someone who can build a solution."